**Q: We use an API key for our Claude deployments in Foundry today and want to add a Claude Mythos model. Same key approach?**

For Claude Mythos models, use Microsoft Entra ID tokens. Claude in Microsoft Foundry supports two authentication methods: API keys, which you copy from a deployment in the Foundry portal, and Entra ID tokens, which let you manage access with Azure role-based access control. To use Entra ID, enable it for your Foundry resource, obtain an access token, and send it in the `Authorization: Bearer {TOKEN}` header. Both methods share the endpoint format `https://{resource}.services.ai.azure.com/anthropic/v1/*`, where `{resource}` is your Foundry resource name.